**Nothing sits in front of our server, but outbound model calls go through a gateway. We're on self-hosted Claude Managed Agents 0.15.0. Can we skip the network checks when upgrading?**

No. The proxy, firewall, and model gateway checks apply when two conditions hold: you upgrade from release 0.16.0 or earlier, and traffic to or from your server crosses a proxy, firewall, or model gateway. Release 0.15.0 meets the first condition, and your outbound gateway meets the second.

The checks cover two directions. Traffic to your server involves path rules for `/cma-server/` and redirects on a Kubernetes dispatcher's `ANTHROPIC_BASE_URL`. Traffic from the server to your inference provider involves added `cache_control`, filtered headers and fields, streaming, and web tools. With your layout, the second group is the one to review.